**Handling declined turns before a model upgrade**

Detecting a turn that the agent refused is part of preparing a Claude Managed Agents (beta) client for a new model. It needs care, since a refusal that comes without details can resemble a normal finish. Do the check when the session goes idle and emits `session.status_idle`, and read both stop fields, `stop_details` and `stop_reason`, because a match in either one counts. The type value that marks the turn as refused is `refusal`.